**A runner that exits after its host wakes up**

If the machine hosting a Claude Code self-hosted runner goes to sleep, the runner process is cut off from Anthropic. After a long enough gap of this kind, whatever its cause, the runner may shut down upon reconnecting instead of resuming its polling for sessions, and you need to launch it again. This concerns self-hosted environments, a public beta available on Team and Enterprise plans. The log identifies the situation with a `[runner:fatal]` line that reads either `runner record gone server-side` or `poll auth failed`.